What can Anthropic do in Azure once a key is connected for Claude's customer-managed encryption keys (CMEK)? It can view that key's metadata, and it can wrap and unwrap other keys with it. Its application, `anthropic-cmek-client-us`, has no Microsoft Graph permissions among its requests. The access comes from a role assignment made on the **Access control (IAM)** tab of the individual key in Azure Key Vault instead of on the vault, and the role to select is **Key Vault Crypto Service Encryption User**.